# Lab exercise: from an empty queue to `workers_polling=1` with the Python SDK

In this lab you connect a Linux worker to a self-hosted environment in Claude Managed Agents (beta, Claude API). The environment is a work queue, and the worker is the process that runs the agent's tool calls. You use two machines, and each holds a different secret.

**Part 1, your own machine.** With your Claude API key, create the environment and note its ID.

```python
import anthropic

client = anthropic.Anthropic()

environment = client.beta.environments.create(
    name="self-hosted", config={"type": "self_hosted"}
)
print(environment.id)
```

**Part 2, the Claude Console.** Open the new environment and click **Generate environment key**. Creating the environment in code doesn't change this step, because these keys are issued only in the Console. They also don't work if you use Managed Agents through a cloud platform, where the worker uses that platform's credentials.

**Part 3, the worker host.** With the `ant` CLI installed, export the key and ID, make the directory, and start polling.

```bash
export ANTHROPIC_ENVIRONMENT_KEY="sk-ant-oat01-..."
export ANTHROPIC_ENVIRONMENT_ID="env_..."
sudo mkdir -p /workspace && sudo chown "$USER" /workspace
ant beta:worker poll --workdir /workspace
```

The worker picks up both variables and keeps polling until you stop it. `/workspace` matches the place where Anthropic's cloud sandboxes keep skills and repositories. Omitting `--workdir` makes the current directory the working directory.

**Part 4, back on your own machine.** Put the Claude API key, not the environment key, in `ANTHROPIC_API_KEY` and read the queue stats.

```python
import anthropic

client = anthropic.Anthropic()
environment_id = "env_..."

stats = client.beta.environments.work.stats(environment_id)
print(f"workers_polling={stats.workers_polling}")
```

A value of 1 or more means that a worker is connected.

**Check your understanding.** Why not run Part 4 on the worker host? It needs the Claude API key, and the agent's tool calls could read that key if it were stored there.